**Async tools without a script**

Async tools on a self-hosted Claude Managed Agents server are invoked by the agent itself, call by call, with no script written to drive them. They also aren't for every inference setup. Create sessions without async tools if the server sends model calls through a model gateway, or if it uses Amazon Bedrock in AWS GovCloud.